Seeing which users belong to a Zoom Contact Center region and assigning users to that region fall under different classic OAuth scopes, as listed in `classic-scopes.md` from the Zoom plugin (anthropics/knowledge-work-plugins). Assigning users sits alongside creating, updating and deleting a region, all under `contact_center_region:write:admin`. Listing a region's users sits alongside fetching one region and listing regions, and those three lookups belong to `contact_center_region:read:admin`.